Before a new regulatory requirement can be compared with a company's policies, someone has to decide which policy it belongs against. Some requirements land on a policy that explicitly deals with the subject (a direct hit). Others raise a new sub-issue beside a topic that a policy already handles (indirect). The rest are addressed by no policy at all (no match), and their gap is recorded as "policy doesn't exist". This three-way mapping of each requirement to its closest indexed policy is Step 2 of `policy-diff`, a regulatory-legal plugin skill in Anthropic's claude-for-legal repository.